For work with K-12 (kindergarten through twelfth grade) standards, skills, and learning progressions, the Claude marketplace has an entry devoted to those three subjects. The plugin is named Learning Commons. In the address of its page, claude.com/marketplace/plugins/learning-commons-knowledge-graph, it appears under the longer identifier learning-commons-knowledge-graph.